**`repositories` and `read_only_repositories` across SDK languages**

`repositories` is the write access list of a Bundle in the Claude Tag API, a beta for Claude Enterprise organizations only, and `read_only_repositories` is its read-only counterpart. Some SDKs spell these fields differently. In C# and Go, the write list is `Repositories` and the read-only list is `ReadOnlyRepositories`. In Java and PHP, the read-only list is `readOnlyRepositories`. Error messages such as those for `repository_read_only` and `repository_writable` use the API spellings `repositories` and `read_only_repositories`.